A finance lead, Henrik, has his own method for preparing month-end summaries and explains it to Claude Cowork again each month. His team also has shared know-how that lives mostly in people's heads, and he would like Claude Cowork to draw on that as well.

Two features fit, and the Claude Academy course "Introduction to Claude Cowork" gives each one a lesson. Skills are presented as the way to teach Claude Cowork your own way of working, in the lesson "Skills: Teach Claude Cowork your way". Plugins are presented as the way to encode a team's expertise, in the lesson "Plugins: Encode your team's expertise". Henrik finds both lessons under "Make Claude Cowork yours". For his personal month-end method he takes the skills lesson, and for the team's collective knowledge he continues to the plugins lesson, which comes next.